Switching thinking off on Claude Sonnet 5.5 takes a different value than code written for Claude Sonnet 5 might send. The Claude API answers this setting with a 400 on Claude Sonnet 5.5:

```
thinking: {type: "disabled"}
```

The fix has two parts. Keep effort no higher than `high`, and change the type to `between_tools`:

```
thinking: {type: "between_tools"}
```